Viktor runs a gateway that passes only a short list of approved models. He added the one model that employees chat with and nothing more. Now the gateway log shows rejected requests for `claude-sonnet-5`, which nobody selected, while developers work in Auto mode.

Those requests match Claude Code's built-in safety check. In Claude Desktop on 3P (third-party), Auto mode lets Claude decide which actions need approval, and risky actions are checked. Until Anthropic ends the built-in check, it steps in, and the organization's gateway must accept the model that it uses. By default that model is `claude-sonnet-5`.

Viktor adds `claude-sonnet-5` to the models his gateway accepts. This matters even though he never set `autoModeEnabled`, because with the key unset Auto mode is offered in Code and new Code sessions normally start in it.